A developer is setting up a recipe app that sends photos of dishes to Claude. She has found one setting about where the model runs and assumes it also decides where her stored data lives. On Claude Platform these are two independent data residency settings.

Inference geo controls where model inference runs. It works per request through the `inference_geo` API parameter, supported on Claude 4.6 and later models, and it can also be set as a default for the workspace.

Workspace geo controls where data is stored at rest and where endpoint processing occurs, such as image transcoding and code execution. It is configured at the workspace level in the Claude Console.

For the recipe app, where the model reasons about a dish is an inference geo question. Where the image transcoding happens is a workspace geo question, and changing `inference_geo` on a request does not alter it.